# Worked example: whose limit is this, and what is in `auto_raise`?

An administrator has the ID of a spend limit and wants to know which scope it covers. In the Claude API, a spend limit is a cap on metered spend for one scope and period, and the beta organization API's Get Spend Limit endpoint returns one when given its ID.

**The request.** The administrator calls `GET /v1/organizations/spend_limits/{spend_limit_id}`, replacing the placeholder with the ID. The string `spend_limit_id` is the sole path parameter, so the ID alone selects the limit.

**The reply.** Suppose the returned object matches the endpoint's example response. These are the two nested parts, with the other fields trimmed:

```json
{
  "auto_raise": {
    "expires_at": "2019-12-27T18:11:19.117Z",
    "reverts_to": {
      "amount": "50000",
      "type": "amount"
    },
    "spend_limit_increase_request_id": "spend_limit_increase_request_id"
  },
  "scope": {
    "type": "user",
    "user_id": "user_01WxYzAbCdEfGhJkMnPqRsTu"
  }
}
```

**Reading `scope`.** The field is an object, so the administrator looks at `scope.type` first. It says `"user"`, which marks a user-scoped limit, and `scope.user_id` identifies the user as `user_01WxYzAbCdEfGhJkMnPqRsTu`. No top-level `user_id` exists in the example; the value is reached through `scope`.

**Reading `auto_raise`.** Three values are available. At `auto_raise.expires_at` is a timestamp, `2019-12-27T18:11:19.117Z`. At `auto_raise.reverts_to` is another object, `{"amount": "50000", "type": "amount"}`. The third member is `auto_raise.spend_limit_increase_request_id`, shown here with placeholder text.

**Result.** From a single lookup by ID, the administrator notes the user the cap applies to, along with the `expires_at`, `reverts_to` and request ID values held under `auto_raise`.